**`created_by` in a Plugin version**

`created_by` identifies who uploaded a version in the response of Create Plugin Version (`POST /v1/organizations/plugins/{plugin_id}/versions`). It is null when the uploader was not recorded. An example value gives an `email_address`, a `type` of `user_actor`, and a `user_id` prefixed `user_`:

```json
"created_by": {
  "email_address": "user@example.com",
  "type": "user_actor",
  "user_id": "user_01WxYzAbCdEfGhJkMnPqRsTu"
}
```

The Plugins API is available only to Claude Enterprise organizations, and neither to Claude Platform (Claude Console) organizations nor to organizations with HIPAA readiness enabled.